Working in Python, TypeScript or Go gives you a prebuilt place to register custom tool implementations (tools written in your code) for a Claude Managed Agents (beta) self-hosted sandbox; no other SDK has this class. You supply a factory that provides your tool next to the built-in toolset, as this Python call does with a tool named `get_order_status`:

```python
await EnvironmentWorker(
    client,
    environment_id=environment_id,
    environment_key=environment_key,
    workdir="/workspace",
    tools=lambda env: [*beta_agent_toolset_20260401(env), get_order_status],
).run()
```

The class is `EnvironmentWorker`, and the factory is its `tools` option, spelled `ToolsFunc` in Go.